To keep results small, the author of a developer-docs research bot planned to report only the tab that changed after each browser action. With five tabs open, his code would list just one.

The browser use tool (`browser_toolset_20260801`) expects the whole picture. Your application reports tabs in a `browser_state` content block, and its `tabs` array is the full inventory of open tabs after the call, not a delta:

```json
{
  "type": "browser_state",
  "tabs": [
    {
      "tab_id": "tab-1",
      "title": "Documentation",
      "url": "https://example.com/docs",
      "active": true
    }
  ]
}
```

This example describes a browser with one open tab. For five open tabs, the array holds five entries. `tabs` may be empty. Whenever it isn't, exactly one entry carries `"active": true`, so the bot's executor marks a single tab as active and lists the others without that mark.